The non-streaming guard in the Claude API Python SDK raises `ValueError` when the SDK estimates that a request will take more than about 10 minutes. A large `max_tokens` on a request that does not stream is what sets it off. The guard exists because idle connections drop. It is the SDK that refuses the request, based on its own estimate. Streaming the request, or explicitly overriding `timeout`, suppresses the guard.